Enterprise Frontier Safeguards, known as EFS, has beta status on Claude Platform. Customers use it under their agreement with Anthropic, which can include the Internal use only terms, the Commercial Terms of Service (https://www.anthropic.com/legal/commercial-terms) and the Service Specific Terms (https://www.anthropic.com/legal/service-specific-terms). EFS is one of the ways an organization obtains access to customer-managed keys (CMEK), with which Anthropic encrypts data using a key that the organization holds. Enterprise Data Controls is the other way.